**What kinds of BioRender templates can Claude reach?**

*Our lab makes everything from conference posters to patient handouts. I assumed the BioRender connector in Claude only covers figures for journal papers. True?*

No, the range is wider than publications. The BioRender connector gives Claude access to BioRender's scientific templates, which include professionally designed figure templates for meetings, presentations, research posters, grant applications, publications, patient material and internal workflows, among other uses. Your posters and your patient handouts both fall within that list. The library also includes visual assets that are updated regularly and curated by medical illustrators. To reach any of it, connect BioRender to Claude and log in with an active BioRender account. Searching the templates is free on all BioRender plans.